**Q: There's an `lti_platform_created` event in our activity log. I figured one of our admins must have set that up, but nobody remembers doing it. Who did?**

It wasn't an action by your admins. In the Claude Compliance API activity feed (`GET /v1/compliance/activities`), `lti_platform_created` records that Anthropic staff created an LTI platform integration on behalf of an organization. Its counterpart, `lti_platform_updated`, records that Anthropic staff updated an LTI platform integration, again on the organization's behalf. The objects are named `LtiPlatformCreated` and `LtiPlatformUpdated`. To see which platform the event concerns, read `lti_platform_id`, the platform's UUID, which both activities carry. Each one also includes an `actor`.